**Rendering a first page: pypdfium2 compared with pdfjs-dist**

The PDF skill reference in Anthropic's anthropics/skills repository shows two ways to render a PDF page. One uses pypdfium2 in Python and ends with an image file. The other uses pdfjs-dist, the Apache-licensed package of Mozilla's PDF.js browser rendering library, and ends with a drawing on an HTML canvas.

| Stage | pypdfium2 | pdfjs-dist |
|---|---|---|
| Load | `pdfium.PdfDocument("document.pdf")` | `pdfjsLib.getDocument('document.pdf')`, then await `.promise` |
| First page | `pdf[0]` | `await pdf.getPage(1)` |
| Scale is passed to | `page.render()` | `page.getViewport()` |
| Result | Bitmap, converted with `to_pil()` | Canvas drawing |

In the Python version, `scale=2.0` raises the resolution and `rotation=0` applies no rotation. The bitmap becomes a PIL image, which is saved as a PNG.

```python
import pypdfium2 as pdfium

pdf = pdfium.PdfDocument("document.pdf")
bitmap = pdf[0].render(scale=2.0, rotation=0)
img = bitmap.to_pil()
img.save("page_1.png", "PNG")
```

The browser version first sets the worker path, a step the reference marks as important for performance. `getDocument` returns a loading task whose promise yields the document, and `pdf.numPages` then reports its length. Page numbers start at 1 here, unlike the zero-based index in pypdfium2. A viewport supplies the height and width for the canvas, and rendering needs both that viewport and the canvas's `'2d'` context.

```javascript
import * as pdfjsLib from 'pdfjs-dist';

pdfjsLib.GlobalWorkerOptions.workerSrc = './pdf.worker.js';

async function renderPDF() {
    const loadingTask = pdfjsLib.getDocument('document.pdf');
    const pdf = await loadingTask.promise;
    const page = await pdf.getPage(1);
    const viewport = page.getViewport({ scale: 1.5 });

    const canvas = document.createElement('canvas');
    const context = canvas.getContext('2d');
    canvas.height = viewport.height;
    canvas.width = viewport.width;

    await page.render({ canvasContext: context, viewport: viewport }).promise;
    document.body.appendChild(canvas);
}
```